Bulbul Gupta is CEO and President of Pacific Community Ventures (PCV), a nonprofit small business lender whose voice survey tool AIKKA runs on Claude Opus. In Anthropic's customer case study she said, "Claude has brought the analysis time down massively." She qualified that by saying it is still on PCV's team to monitor, evaluate and assess the insights, and to communicate the "so what" to external stakeholders.